**Q: Do I have to register each Slack channel in the admin console before Claude Tag can be configured for it?**

You don't have to create anything for channels that Claude Tag is already in. Whenever Claude Tag (Claude working in Slack, on Team and Enterprise plans) is added to a channel in Slack, that channel shows up automatically as a scope, a configurable level with its own page, under its workspace on the Channels tab of Claude's access. The search field on that tab finds a channel by its name or its ID. If you want to set up a public channel before Claude Tag joins it, search for it and pick it from `Channels Claude isn't in` in the results, which gives it a page early.